**Question:** Okay, this is a random mix, but I want to finally cook a decent carbonara, and I also have a history itch about Uruguay. Is it weird to ask Claude to teach me both?

**Answer:** Not weird at all. Learning something new is one of the things people use Anthropic's Claude for, and the subjects can be as unrelated as yours. You can ask Claude to teach you how to make Pasta Carbonara and also ask it about 20th century Uruguayan history. Technical and physical skills fit too: Claude can walk you through using a new library in Python, or explain how to ride a pogo stick.